**View, create, replace or error: text editor results in the Claude API**

A text editor code execution result from the Claude Messages API comes in four forms. Viewing is reported as `text_editor_code_execution_view_result`, creating as `text_editor_code_execution_create_result`, and string replacement as `text_editor_code_execution_str_replace_result`. An error is reported as `text_editor_code_execution_tool_result_error`. Exactly one of them fills the `content` field, next to `tool_use_id`, in the response block named `text_editor_code_execution_tool_result`.